Who took which of Anthropic's courses on using Claude, and who finished? Those courses are hosted at academy.claude.com, a site named Claude Academy, where one member's record in one course is called an enrollment. A Claude Enterprise organization without HIPAA readiness enabled can bring the answers into its own systems by listing its enrollments through the Admin API.